**Integration paths in the Zoom plugin's Contact Center runbook**

The Contact Center 5-Minute Preflight Runbook, part of the partner-built Zoom plugin in Anthropic's knowledge-work-plugins repository, opens by asking developers to confirm their integration path. It lists three. A Contact Center app inside the Zoom client uses Zoom Apps SDK APIs and events, such as:

```
getEngagementContext
onEngagementStatusChange
```

A website embed follows the Contact Center web SDK/campaign script path. A native mobile app relies on the Android/iOS Contact Center SDK binaries and service lifecycle. In the runbook's words, "Wrong path is the top source of confusion."